After a successful installation-setting write, a Claude Enterprise caller can read several details from the response body. In an example 200 response, `plugin_id` names the Plugin, `target` is an object such as `{"type": "organization"}`, and `installation_preference` holds a value such as `"auto_install"`. Two timestamps appear as `created_at` and `updated_at`, and `type` is set to `"plugin_installation_setting"`. This response comes from Set Plugin Installation Setting in the Claude Plugins API.